Members of a cycling club ask a PHP ride-planning assistant about conditions and distances, and the developer wants the screen to show each step Claude takes. Currently a hand-written `while` loop matches tool requests to functions and resends the conversation.

The beta tool runner in the PHP SDK replaces that code. It is an iterable that yields Claude's messages. Each iteration checks whether Claude asked to use a tool. If it did, the runner executes the tool, sends the result back automatically, and yields Claude's next message. With tools defined as `BetaRunnableTool` objects, the loop body only displays progress:

```php
$runner = $client->beta->messages->toolRunner(
    maxTokens: 1024,
    messages: [['role' => 'user', 'content' => 'Is it sunny in Ghent?']],
    model: Model::CLAUDE_OPUS_5_6,
    tools: [$getWeather, $calculateSum],
);

foreach ($runner as $message) {
    foreach ($message->content as $block) {
        if ($block instanceof BetaToolUseBlock) {
            echo "[Tool call: {$block->name}]\n";
        }
    }
}
```